**Telling 401, 403, and 404 apart**

A retail holding company's developer builds one tool to sign staff out of Claude across its store chains. It logs every failure as "access problem," which leaves the operators guessing.

On the beta Claude Enterprise Admin API endpoint `POST /v1/organizations/users/{user_id}/sign_out`, each status points to a different cause:

- **401:** The key is missing, invalid, or deleted, or it was created for a parent organization and isn't bound to one organization.
- **403:** The key lacks the `write:members` scope.
- **404:** No member with that ID is in the organization.

The parent-organization case matters for a holding company. A `write:members` key works only in the organization it was created in, so each linked organization needs its own key, created by that organization's primary owner. The tool should pick the key for the chain where the person is a member and show operators a distinct message for each status.